# An open database console left over from lunch

A salmon farm's feeding-schedule agents run on self-hosted Claude Managed Agents on Kubernetes. Sandboxes and servers are stopped, the backup is done, and a colleague mentions that he began a transaction in a database console hours ago and never closed it.

That leftover matters. The new release migrates the database, meaning it changes the schema, before it starts the server. A long-running transaction can block the migration, and so can a long-running query.

The first step of starting the new release on Kubernetes is therefore to look at `pg_stat_activity` in the database and check that it shows neither one. Once it is clear, upgrade the server chart from the new archive's top directory, adding `--timeout 30m` if the database exceeds a few gigabytes:

```bash
helm upgrade cma-server kubernetes/server/chart --namespace cma-server -f cma-server-values.yaml --wait
```